**What you can learn about Claude's activity in Claude Tag**

A quick check in Claude Tag can show that Claude is still working, that it started 6m ago, and that the thread isn't muted. It won't reveal what the task is, and it includes no quotes from the conversation. A heading such as "Claude in this thread" comes first and identifies the scope, which is a thread, a channel, or a DM. All of this arrives in the private note that Claude sends in response to `@Claude !status`.